# How to set up skills and plugins under the HIPAA configuration

These steps are for an Owner of a HIPAA-ready Claude Enterprise organization whose Primary Owner has applied the HIPAA configuration to Claude Code (local mode) and Claude Cowork (local mode). Anthropic's Business Associate Agreement (BAA) covers none of the features below. Each switch makes a feature usable and leaves it outside the BAA.

1. **Review the content yourself.** Skill and plugin security scanning isn't available while the configuration is applied. Read each skill and plugin before you provide it to members.

2. **Open the settings.** Go to Organization settings > Plugins & skills and select the "Policy" tab.

3. **Turn on Skills.** This single setting governs three things that stay off until you enable it: the skills that ship with Claude Code, the skills in a member's Claude account (whether the member uploaded them or the organization provided them), and the organization plugin marketplace.

4. **Decide whether members can author skills.** Creating skills in Claude and Cowork needs two settings in the "Policy" tab, Skills and User-created skills. With only one of them on, creation stays off. Record a skill in Cowork, the feature in which Claude watches the screen, is not available under the configuration, and no setting enables it.

5. **Choose how skills can be shared.** Turn on skill sharing to let a skill go to one member or to the whole organization. Sharing with a group depends on its own setting, Share with groups, in the same tab.